**Two things called "proxy" in one install**

At a regional newspaper, an engineer is deploying an MCP tunnel for Claude Enterprise so that editors can search the photo archive through an MCP server. The data center sends web traffic out through a corporate gateway. She sees `mcp-proxy` in the tunnel stack and assumes that it replaces the gateway.

It doesn't. `mcp-proxy` is the stack's own proxy, and the corporate gateway is a separate thing: an HTTP forward proxy that belongs to the network. Two parts of the stack, the setup component and the tunnel client, can make their connections to Anthropic through that forward proxy. This holds even when the forward proxy intercepts TLS, meaning that it decrypts the connections passing through it. She keeps `mcp-proxy` in the stack and gives the gateway's address to the setup component and the tunnel client in the `HTTPS_PROXY` environment variable.